Don't count on the tunnel stack's setup component to flag an incorrect domain for a Claude Enterprise MCP tunnel, because it has no means of detecting one. The safeguard is manual. An Owner (Owner or Primary Owner) views the tunnel's page in claude.ai and checks that the tunnel ID and the domain shown there match what you wrote. On Helm, the file to compare is `values.yaml`, and on Docker Compose it is `.env`.